**Comparable metrics versus size metrics in the comps-analysis skill**

The comps-analysis skill in Anthropic's anthropics/financial-services repository sorts the columns of a comparable company analysis into two groups and treats them differently.

| | Comparable metrics | Size metrics |
|---|---|---|
| Columns | Revenue Growth %, Gross Margin %, EBITDA Margin %, EPS, EV/Revenue, EV/EBITDA, P/E, Dividend Yield %, Beta | Revenue, EBITDA, Net Income, Market Cap, Enterprise Value |
| Statistics | Needed | Not needed |

EV here stands for enterprise value, EPS for earnings per share, and P/E for price relative to net earnings. The skill omits statistics for size metrics because absolute Revenue, EBITDA and Net Income vary with a company's scale, and because Market Cap and Enterprise Value are not comparable when companies differ in size.

Every comparable metric receives five statistics beneath the company data, running from highest to lowest. For the example range B7:B9, they are Maximum `=MAX(B7:B9)`, 75th Percentile `=QUARTILE(B7:B9,3)`, Median `=MEDIAN(B7:B9)`, 25th Percentile `=QUARTILE(B7:B9,1)` and Minimum `=MIN(B7:B9)`. Quartiles are included because they reveal the distribution of the peer group, which an average alone does not. In the skill's words, "A 75th percentile multiple tells you what "premium" companies trade at."

The suggested number formats also vary by type of value. A percentage is shown to one decimal, such as 12.3%, and so is a margin, such as 68.7%. A multiple appears as 13.5x, while a dollar amount has no decimals and uses a thousands separator, such as 69,632. All metrics are center-aligned in a borderless grid with even column widths and consistent row heights. These formats are defaults, and a template or formatting instruction from the user replaces them.